**Q: I'm new to streaming. If a Claude stream dies halfway in the Anthropic TypeScript SDK, does my `for await` loop lose whatever had already come in?**

Those events still reach your loop. When a stream fails, a `for await` loop in the TypeScript SDK yields the events that arrived before the failure and only then throws the error. Your loop body therefore processes the partial output first, and the exception follows it. Wrap the loop in `try`/`catch` to handle the failure while keeping what you collected:

```ts
const stream = anthropic.messages.stream({
  model: 'claude-sonnet-5-6',
  max_tokens: 1024,
  messages: [{ role: 'user', content: 'What are the first 3 prime numbers?' }],
});

const received = [];
try {
  for await (const event of stream) {
    received.push(event);
  }
} catch (error) {
  console.error('Stream failed after', received.length, 'events', error);
}
```